Leaving the scopes blank in Claude Desktop's OpenID Connect settings for a bootstrap server breaks sign-in at the identity provider. The `scopes` field inside `bootstrapOidc` is required and takes a space-separated list. In an MDM profile it belongs inside the single JSON string for `bootstrapOidc`, as separate values for child fields do not work. The symptoms that point to a blank `bootstrapOidc.scopes` are an `invalid_request: scope` message or, on Entra, the code `AADSTS900144`.